**Q: My business is pretty boring most months, honestly. What does the growth-pulse skill in Anthropic's Small Business plugin say when nothing much changed?**

It should say so plainly. The skill's output template tells Claude, "Do not manufacture drama. A calm month should read calm." Its sample for a steady month opens with "Nothing moved much," and the only item under "Do these three things" is "Nothing urgent this week," plus a note that referral share, up three months running, deserves a deliberate test next month. The template gives its reason: "A pulse that invents three urgent actions every week trains the owner to stop reading it."